Plan Mode is recommended in Claude Code for any change that touches more than two or three files. A plain request for a plan is an alternative to switching modes:

```
Before changing anything, list the files you'll touch and what you'll do in each.
```

The user reads the resulting list and corrects it in plain English, for example "skip `legacy/`, and don't touch the tests yet". After those corrections, the user lets Claude execute the plan.